Event listeners that get attached several times, or that get detached too early, are the likely explanation when a Zoom Meeting SDK app on Linux shows random event behavior. A developer facing that symptom should look at where listeners are added and where they are removed. The link between the symptom and these two causes is drawn in the fast decision tree of the "Meeting SDK Linux 5-Minute Preflight Runbook", part of the Zoom plugin in Anthropic's knowledge-work-plugins repository.